Claude Platform on AWS serves the Update a Credential endpoint from its own host rather than from `https://api.anthropic.com`. The host name includes the AWS region, and the path `/v1/vaults/{vault_id}/credentials/{credential_id}` matches the one used on the Claude API. A POST to the address below, with the beta header `anthropic-beta: managed-agents-2026-04-01`, updates a credential stored in a vault.

```
https://aws-external-anthropic.$AWS_REGION.api.aws/v1/vaults/$VAULT_ID/credentials/$CREDENTIAL_ID
```